**Decision guide: which chunking method fits your RAG documents?**

Chunking means splitting documents into pieces that a RAG (Retrieval Augmented Generation) system can retrieve and add to a prompt. No method wins everywhere, and the Claude Academy course "Claude with Amazon Bedrock" ties the choice to the specific use case. These questions narrow it down.

**Do users upload the files, with no promise about their format?** Character-based chunking, which slices by character count, is often the safest pick. It handles any document type, which makes it the most dependable fallback.

**Are the documents internal and well structured?** Section-based chunking, which splits at section headers, gives excellent results on structured material and can outperform the other methods there.

**Is the content mostly prose?** Sentence-based chunking groups whole sentences and strikes a good balance between context and meaning. Be careful with code and technical documents, where periods appear in unexpected ways and the method can struggle.

**Is relevance worth extra expense?** Semantic-based chunking uses NLP (natural language processing) techniques to put related sentences or sections together. Its chunks are more relevant, but it is costly.

| Documents or priority | Method |
|---|---|
| Unknown formatting | Character-based |
| Well-structured internal documents | Section-based |
| Ordinary prose | Sentence-based |
| Higher relevance at higher cost | Semantic-based |

The first choice is often provisional. Begin with a simple method, try it on your own documents and use cases, and adjust it according to the quality of the results that the RAG system returns.